A local Model Context Protocol (MCP) server that only works with files or tools on your machine has no reason to open network connections, so it should not be able to. The same goes for any server whose need for the network has not been demonstrated: no access is the default in cases of doubt. For a server running in a container, cutting the network off takes one flag:

```
--network=none
```